The Zoom Phone 5-Minute Preflight Runbook, part of the partner-built Zoom plugin in Anthropic's knowledge-work-plugins repository, opens with a step called "Confirm Product Prerequisites." It names three items. Zoom Phone licenses must be assigned, and admin access must be available for Phone settings. The third item is conditional: 10DLC/SMS setup has to be complete only when the integration requires SMS.